A query with two expected chunks, only one of which shows up in the top k, earns 0.5 in the reranking evaluation of the Claude Cookbook guide "Enhancing RAG with contextual retrieval" (September 13, 2024). Matching is exact: the expected ("golden") text and the retrieved `original_content` must be equal after `.strip()`. The Python function `evaluate_db_rerank` sums these fractions, divides by the total number of queries, and scales the mean to a percentage, which it reports as Pass@k.

```python
query_score = chunks_found / len(golden_contents)
total_score += query_score
# after all queries
average_score = total_score / total_queries
pass_at_n = average_score * 100
```